**I have an Admin API key, so that should be enough to add a service account to a workspace, right?**

It isn't. The Claude API beta endpoints for service account workspace members, which live under `/v1/organizations/workspaces/{workspace_id}/service_accounts`, do not accept Admin API keys. They require an OAuth access token with the `org:admin` scope, and there are two ways to get one. The first is this command:

```
ant auth login --scope org:admin
```

The second is a workload identity federation (WIF) rule. This requirement applies to all five operations: listing, creating, getting, updating and deleting a service account workspace member.